**Why retired models are missing from the model list**

A plain call to the Claude API's beta `GET /v1/models` endpoint leaves retired models out while still including deprecated ones alongside active ones. A developer who wants retired models must name that stage, and one who wants only active models must narrow the request. Both changes use the `lifecycle[]` filter, which takes at most three of the stages `active`, `deprecated` and `retired`.

```bash
curl -g "https://api.anthropic.com/v1/models?lifecycle[]=active" \
    -H 'anthropic-version: 2026-10-21' \
    -H "Authorization: Bearer $ANTHROPIC_API_KEY"
```